**Worked Example: One Developer, Two Submissions**

Suppose that a developer has signed the Individual Contributor License Agreement v2.2 for the Anthropic Terraform project, the agreement stored as CLA.md in the GitHub repository anthropics/terraform-provider-anthropic. She wants to send Anthropic, PBC two things: a fix that she wrote herself, and a helper that someone else wrote.

*The fix.* Her own work, intentionally submitted for inclusion in the product, is what the agreement calls a Contribution. She wonders whether she must help users who have trouble with it later. Section 6 (Support and Warranties) says that she is not expected to provide support beyond what she desires to give. She may help at no charge, charge a fee, or offer no support at all.

She also asks whether she is guaranteeing that the fix suits anyone's purpose. Under the same section, she provides it on an "AS IS" basis, without warranties or conditions of any kind, express or implied, unless applicable law requires them or they are agreed to in writing. Fitness for a particular purpose is one of the named exclusions, along with merchantability, non-infringement and title, and the exclusion is not limited to those four.

*The helper.* Because this code is not her original creation, section 7 (Third-Party Work) applies. She may submit it, separately from any Contribution, so it does not travel with her fix. She identifies the complete details of its source and of any license or other restriction that she is personally aware of, including but not limited to related patents, trademarks and license agreements. She then marks it conspicuously as "Submitted on behalf of a third-party: [named here]".